# Briefing: The Meeting UUID as a Room Identifier in Zoom Apps

Participants who share state in a collaborative Zoom App need a common room name to synchronize under. The Collaborative Apps guide of the Zoom plugin, found in Anthropic's knowledge-work-plugins GitHub repository, takes that name from `zoomSdk.getMeetingUUID()`.

**Why this value.** Everyone in the same meeting or room receives an identical UUID. The condition to remember is that the UUID is different in breakout rooms.

**Use in server relay.** In this pattern the client talks to its own backend through a Socket.io connection. It joins a room named by the UUID, sends user actions as `action` events, and re-renders on each `state-update` event it receives.

```javascript
const socket = io('https://your-server.com');
const { meetingUUID } = await zoomSdk.getMeetingUUID();
socket.emit('join', { room: meetingUUID });

socket.on('state-update', (state) => renderApp(state));
socket.emit('action', { type: 'vote', option: 'A' });
```

**Use in CRDT sync.** The conflict-free pattern imports `yjs` and takes `WebrtcProvider` from `y-webrtc`. After creating a document with `new Y.Doc()`, the app gives the UUID to the provider as its first argument, the room name, and from then on changes sync automatically via CRDT.

```javascript
import * as Y from 'yjs';
import { WebrtcProvider } from 'y-webrtc';

const { meetingUUID } = await zoomSdk.getMeetingUUID();
const ydoc = new Y.Doc();
const provider = new WebrtcProvider(meetingUUID, ydoc);
```

Both patterns fetch the identifier with the same line of code. They differ in where it goes: into a `join` event for server relay, and into the `WebrtcProvider` constructor for CRDT sync.